**Q: What was Kai trying to build, and what stood in the way?**

The cybersecurity startup Kai wanted to run every phase of Continuous Threat Exposure Management (CTEM) autonomously. CTEM is the cycle of identifying, prioritizing, validating, and remediating exposures. Kai's target was to match the speed of attackers and the accuracy of a senior analyst.

Distilling intelligence from unstructured data at scale was the obstacle. To get past it, Kai needed a model able to produce analyst-grade intelligence across millions of signals without giving up the accuracy that makes the output actionable. Kai went on to select Claude as its platform's analysis layer.